**Q: We run one service on the Claude API and another on Claude Platform on AWS. Could Claude Mythos 5.1 be our shared model for advisor work on both?**

Only on the first. The advisor (beta) lets an executor model consult a stronger model mid-generation, and its Mythos support differs between the two platforms. The Claude API lists four Mythos models for it: Claude Mythos 5.2, Claude Mythos 5.1, Claude Mythos 5 and Claude Mythos Preview, on both the Messages API and Claude Managed Agents. Claude Platform on AWS lists none of them, and switching between the Messages API and Managed Agents there doesn't change that.

For a model that both platforms list, look at the Fable, Opus, Sonnet and Haiku families. Claude Fable 5.1 is one example, provided your executor accepts it as advisor.